A computer science student has inherited an Android project from last year's class. Her first goal is modest: get the app to compile and see whether its tests pass. She has heard that Claude can be connected to an Android project's build, and she wants to know which tools handle that part.

The plugin she is looking at is Replicant MCP, an Android MCP server for AI-assisted Android development in the Claude marketplace. It builds and tests with Gradle, and four of its 14 tools carry the `gradle-` prefix:

```
gradle-build
gradle-test
gradle-list
gradle-get-details
```

The names `gradle-build` and `gradle-test` correspond to her two goals, and `gradle-list` and `gradle-get-details` complete the Gradle group. Replicant MCP is used through natural conversation with Claude, so she can state in ordinary words that she wants the project built and tested.